**`components` is empty but `reach` says `privileged`. Bug?**

That combination is expected in the Claude Enterprise Plugins API. `reach`, the one-value summary of how far a plugin version extends on members' machines and beyond, takes into account everything the version declares. The `components` list is narrower: it leaves out monitors, LSP servers, workflows, and app settings, all of which `reach` counts.

As a result, a version whose `components` list is empty can still be `privileged`. A version declaring only a monitor (a background command that keeps running during a session) is one example. An empty-list version can even be `remote` when something else it declares makes it so. Don't infer a `contained` rating from an empty `components` list.